Suppose a request to run tests reaches a dental-lab ordering system's agent with no package name, or with a number where text belongs. The developer wonders whether to announce the job as started and report the problem afterward.

Anthropic's Python example for async tools on the Claude Messages API rejects such a call on the spot. A running call is one that the loop has started in the background and answered with `"status": "running"`, and a call with bad input never gets that far. The `start_tests` function checks the input before anything else:

```python
package = tool_input.get("package")
if not isinstance(package, str):
    return {
        "type": "tool_result",
        "tool_use_id": tool_use_id,
        "content": "Missing input: package",
        "status": "failed",
    }
```

One `isinstance` test covers both cases, since `get` returns `None` for an absent key. No work goes to the executor, nothing is recorded as running, and Claude receives a failed result that names the missing input.